Four hex codes, `#e76f51`, `#f4a261`, `#e9c46a` and `#264653`, make up a single color palette in Anthropic's theme-factory skill. In that order, the skill names them Burnt Orange, Coral, Warm Sand and Deep Purple. The theme that groups them is Sunset Boulevard, defined in `skills/theme-factory/themes/sunset-boulevard.md` in the anthropics/skills GitHub repository.